A plant geneticist has three recurring chores. She retypes a description of her project at the start of every AI conversation, she spends Monday mornings scanning journals for new papers, and she has no way to tell whether the latest model release changes anything for her. AI Fluency for Scientists, a beta course on Claude Academy, has learners build one thing for each chore. The first is a workspace where Claude already knows her research, so she can stop explaining it. The second is an agent that finds the new papers in her field and reports to her every week. The third is a five-task benchmark, a set of tasks that shows whether a new model is better at her work.